**Q: Am I right that the claude-automation-recommender skill pitches Sentry MCP as more than a way to look at errors, so Claude would go after the cause and propose a fix?**

Yes, that matches what it says. The skill belongs to the claude-code-setup plugin in anthropics/claude-plugins-official, and its reference on MCP (Model Context Protocol) servers states the value of Sentry MCP this way: "Claude can investigate Sentry issues, find root causes, and suggest fixes." That covers three things: looking into an issue recorded in Sentry, tracing it to its root cause, and proposing a fix. The wording is "suggest fixes", so the claim is about proposals. The same entry rates Sentry MCP as best for error tracking and debugging.